`tool_use.input["query"]` and `tool_use.id` are the two values a Python handler needs from Claude's call to a custom search tool in the Messages API. The first feeds the search, and the second goes into `tool_use_id` on the reply. Because the `tool_use` block is not always first in `response.content`, find it by iterating and confirm it is not `None`. The function `search_knowledge_base` returns `search_result` blocks.

```python
tool_use = next((block for block in response.content if block.type == "tool_use"), None)
if tool_use is not None:
    hits = search_knowledge_base(tool_use.input["query"])
    reply = ToolResultBlockParam(
        type="tool_result", tool_use_id=tool_use.id, content=hits
    )
```